A front-end designer, Ingrid, often asks Claude Code for small React components such as cards, banners and buttons. Her project is styled with Tailwind and uses named exports, and she is tired of spelling out both points in each request.

She can record them in CLAUDE.md, the Markdown file in the project root that Claude Code reads automatically when a session begins:

```markdown
# Project

This is a Next.js 15 app using the App Router, Tailwind, and Drizzle ORM.

# Code Style
- Use 2-space indentation
- Prefer named exports
```

With the stack and style written there, a plain request to create a React component is enough. Claude Code already knows to use Tailwind for the styling and to follow the code conventions that the file lists.